**Is there an Anthropic guide on making a Claude agent faster without wrecking its accuracy? I found one about cutting spend, but speed is my problem.**

Yes. The Claude Cookbook has a notebook called "Latency Optimization on the Claude API," published November 2, 2026. It shows how to find the fastest agent configuration that still meets your accuracy bar, and it does so by testing each of the Claude API's latency levers on a real eval.

The guide you found is probably the cost optimization cookbook, which covers spend. The two complement each other, because optimizing an LLM workload means balancing quality, cost, and latency. Most Claude cookbooks address output quality, the cost cookbook addresses spend, and the latency notebook addresses speed.